**A colleague says we need a separate admin key just to look at our plugin marketplaces. We already run the Compliance API. Is she right?**

Only partly. She is correct that plugins and plugin marketplaces sit in the Admin API: the Plugins API serves them, and the Compliance API doesn't. Looking at them doesn't take another credential, though. As long as the Compliance API is on, your existing Compliance Access Key can call the Plugins API's read endpoints directly, provided it carries the `read:compliance_org_data` scope. Her advice applies once you want to modify something. Creating, changing or deleting plugins, or altering installation or marketplace settings, takes an Enterprise Admin API key with `write:plugins`.